A weather-data provider keeps a calendar reminder to reissue the TLS certificate on the proxy that links its forecast server to Claude. The team runs a Claude Platform MCP tunnel (research preview) from the Anthropic Helm chart with programmatic access, meaning it authenticates through Workload Identity Federation.

In that mode renewal is automatic. The chart deploys a CronJob named after the Helm `fullname` with the suffix `-cert-renew`. It runs `setup renew-cert` daily at `serverCert.cronSchedule`, whose default is `0 0 * * *` UTC. The job is a no-op unless the server certificate is within `serverCert.renewBefore` of expiry, which defaults to 30 days, so most daily runs change nothing.

Hand reissuing can stop, but oversight stays with the team. The operator remains responsible for monitoring expiry and confirming that renewal completes.